Claude Tag can compare a revised draft with an earlier review from the same Slack channel. It looks back by listing that channel's earlier sessions and reading them, which is why your message should name the timeframe of the review you mean. In this prompt, "last month" does that job:

```text
@Claude review the updated vendor agreement against the checklist, then compare with what the review in this channel found last month and post what changed.
```